Wei, a financial modeler, had a useful conversation inside his team's Claude project and has been pasting screenshots of it into messages, because teammates in the same project can't see it.

They can't see it because chats within a project are not shared by default. In a classic project on a Team or Enterprise plan, Wei can share the chat with a link instead:

1. Click "Share" in the upper right corner of the chat.
2. Click "Share" in the pop-up to create a shareable link.

The link shows a snapshot of the chat. It includes all messages sent before sharing, along with any artifacts. Messages Wei sends after sharing remain private by default, so he can keep working in the same chat, and he can choose to update the snapshot later to include them.